**Can a user dodge our Claude Code model allowlist with an environment variable, or by resuming an old session?**

The `availableModels` allowlist covers both routes. For the main session model, it applies to every one of these: the `/model` command, the `--model` flag, the `ANTHROPIC_MODEL` environment variable, the `model` setting, `ANTHROPIC_DEFAULT_MODEL`, and the model Claude Code restores when someone resumes a session.

Repointing an alias doesn't work either. An alias is a short name such as `opus` that resolves to a specific model. The variables `ANTHROPIC_DEFAULT_OPUS_MODEL`, `ANTHROPIC_DEFAULT_SONNET_MODEL`, `ANTHROPIC_DEFAULT_HAIKU_MODEL`, and `ANTHROPIC_DEFAULT_FABLE_MODEL` cannot send an allowed alias to a model that the list leaves out.